Diego built a React component in which users type @ to mention files or resources. It looks fine at first glance, but he keeps retyping the same inputs by hand to hunt for edge cases.

He can hand this QA work to Claude with computer use, the feature that lets Claude control a desktop and browser directly. The method is to give Claude specific test cases, such as:

1. Verify that typing "Did you read @" displays autocomplete options.
2. Test that pressing Enter properly adds a mention to the text area.
3. Check that pressing backspace after adding mentions shows the autocomplete list in the correct position.

Claude works through each case systematically, taking screenshots, interacting with the interface and documenting what happens. Diego runs the session in an isolated environment and confirms important findings manually.